**Connector use with Cowork's features inside claude.ai chat**

Members who turn on Chat and Cowork unified get Cowork's features within claude.ai chat, and the connector activity recorded during that time has its own place in Claude Enterprise analytics, divided between chat conversations and Cowork sessions. Code that parses the response should allow for the object being absent, which happens wherever Chat and Cowork unified is unavailable, and for null counts in date-range requests when a value cannot be computed. The object is `chat_cowork_unified_metrics`, returned by the Claude API's `GET /v1/organizations/analytics/connectors` to keys with the `read:analytics` scope.